**Decision guide: new or legacy memory in Claude?**

Claude has two versions of memory from chats, and the instructions differ between them. A small number of Team and Enterprise organizations still use the legacy version.

**Check the settings.** Seeing Settings > Memory means the account has the new memory experience. Seeing Memory inside Settings > Capabilities means it has the legacy one.

**Check the organization's agreements.** The new memory experience isn't available under HIPAA or public-sector agreements. If the organization has a custom data retention period that covers chats, it receives the new experience only when the new unified Claude experience is on.

**If the account is on legacy memory, expect the following:**

- It applies to chats on the web, Claude Desktop and Claude Mobile. It isn't currently available for Cowork.
- Claude summarizes conversations automatically and builds a synthesis of key insights across the chat history, leaving out chats in projects. The synthesis is refreshed every 24 hours and supplies context to every new standalone conversation.
- Every project has a memory space and a dedicated project summary of its own, separate from other projects and from non-project chats.

**If the goal is to stop Claude from looking through old conversations,** use the chat search toggle. On legacy memory, open Settings > Your Claude (or Settings > Capabilities in the older Settings layout), find the Memory section, and switch off "Search and reference chats".